Leila is writing test fixtures for a service that Claude Code sessions call from her company's servers. She needs to know which fields of the session's credential are constants and which change.

In a Claude Code self-hosted environment (public beta on Team and Enterprise plans), each session gets a signed JWT in `CLAUDE_CODE_SESSION_ACCESS_TOKEN`. Two of its claims are fixed: `iss` is always `ccr`, and `ccr:role` is always `session_worker`. Other values to model:

| Claim | Value |
| :- | :- |
| `sub` | `ccr:session:<session_id>` |
| `ccr:org_id` | The Anthropic organization ID |
| `jti` | A unique token identifier |
| `iat` | Issued-at time, as a Unix timestamp |
| `exp` | Expiry, as a Unix timestamp |

Tokens last four hours by default and eight hours at most. The runner refreshes a token before it expires, so her tests should allow one session to present several distinct valid tokens.